**Why a Bash hook fails in Claude Code on Windows**

A hook script written for Bash can break on Windows because of the shell that runs it. When Claude Code has no Git Bash available, it uses PowerShell for any shell-form hook whose `shell` field is unset. Two fixes exist, and both need a new session afterward. Installing Git for Windows supplies Git Bash where it is missing. For an existing installation that Claude Code fails to locate, set `CLAUDE_CODE_GIT_BASH_PATH`.